**Managing the Inspector's server catalog with no connection**

Viewing or changing the saved list of Model Context Protocol servers does not require contacting any of them. In the MCP Inspector CLI client, the whole catalog is read with `servers/list` and a single entry with `servers/show`. A new entry, defined by a positional target or `--server-url`, is written with `servers/add`. Changes go through `servers/edit` and deletions through `servers/remove`. Every one except `servers/list` needs `--server`, and together they form the `servers/*` methods.